**Worked example: one typed verdict in `modernize-review`**

Suppose a team using the code-modernization plugin for Claude Code has a system named `billing`, and a reviewer runs the plugin's `modernize-review` command, which records a person's judgement of mined business rules. In the request the reviewer types `RULE-004 wrong: it truncates on purpose`.

Because the verdict was typed, it is recorded as given and no pop-up appears for RULE-004. Had the run been headless, with no AskUserQuestion tool and no typed verdicts, the command would tell Claude to leave every rule unreviewed and say so rather than guess.

The answer is merged into `analysis/billing/RULE_REVIEWS.json`, the file that the live progress pane's review deck (`/modernize-review-pane`) also writes:

```json
{ "system": "billing", "version": 1, "reviews": {
    "RULE-004": { "verdict": "wrong", "at": "<ISO time>", "title": "<the rule's title>", "note": "it truncates on purpose" } } }
```

Other entries already in `reviews` stay as they were, since an earlier entry changes only when a new answer replaces it.

RULE-004 is now not settled. The plugin's `brief` command lists it as an open question and never builds a Behavior Contract on it, and `transform` and `reimagine` will not pin it as the oracle. A rule needing discussion is likewise unsettled, and those two commands stop on a P0 rule still under discussion.

The next command is `/code-modernization:modernize-brief billing`, run again if the brief already exists, because a rule changed. When the plan is already approved, the next command is the brief's next build command.